# Annotated Prompt: Extracting Quarterly Metrics as JSON

To show techniques working together, Anthropic's article "Best practices for prompt engineering for 2026" (November 10, 2025) presents a prompt whose first line asks for key financial metrics from a quarterly report in JSON format. The prompt continues:

```
I need this data for automated processing, so it's critical that your response contains ONLY valid JSON with no preamble or explanation.

Use this structure:
{
  "revenue": "value with units",
  "profit_margin": "percentage",
  "growth_rate": "percentage"
}

If any metric is not clearly stated in the report, use null rather than guessing.

Begin your response with an opening brace: {
```

The article counts five techniques here. The explicit instruction says what to extract. The mention of automated processing supplies context for why format matters. The JSON skeleton is an example structure, the null rule gives permission to express uncertainty, and the last line controls format. The skill, the article says, is choosing the right combination for the need rather than using every technique.

No persona is assigned in this prompt. The article reserves role prompting, which gives the AI an expert persona, for cases where it might help: consistent tone across many outputs, an application requiring a specific persona, or domain expertise framing for complex topics. Stating the desired perspective is often more effective, as in "Analyze this investment portfolio, focusing on risk tolerance and long-term growth potential."

Had the goal been a written report, explicit formatting preferences would give detailed control. The article's sample instruction for reports asks for flowing prose in complete paragraphs, keeps markdown primarily for inline code, code blocks and simple headings, and permits lists only for truly discrete items or on the user's explicit request.